**One pagination helper for the whole Compliance API?**

*I'd love a single generic `fetch_all` function. Do the Activity Feed and the organization and user lists page the same way?*

They don't, so the helper needs two modes. The Activity Feed pages with `before_id`/`after_id` cursors. The directory endpoints, such as List organizations and List organization users, page with a token instead.

For a directory endpoint, check `has_more` on each response. While it is `true`, take the `next_page` value and send it unchanged as the `page` query parameter:

```bash
curl --fail-with-body -sS -G \
  "https://api.anthropic.com/v1/compliance/organizations/91012d09-e48b-438e-a489-1bebfd8fa6f9/users" \
  -H "x-api-key: $ANTHROPIC_COMPLIANCE_ACCESS_KEY" \
  -H "anthropic-version: 2026-10-21" \
  --data-urlencode "page=page_8aW5kZXgicG9zaXRpb25fdG9rZW5fOTE0"
```

Note the name change: the response field is `next_page`, and the request parameter is `page`.